The Zoom plugin's event handling pattern for the Flutter Zoom Video SDK, published in the anthropics/knowledge-work-plugins repository, is set out as three steps. First, the app registers its event listener before joining the session or immediately after joining. Second, it maps `EventType` values to handlers. Third, it keeps the side-effects of those handlers minimal and predictable.